# Test plan for a Go service upgrading to Claude SDK v2

Version 2 of the Go SDK for the Claude API sends API version `2026-10-21` and models a request message as a union. `MessageParam.OfUser` holds a `*UserMessageParam`, `OfAssistant` an `*AssistantMessageParam` and `OfSystem` a `*SystemMessageParam`, and `BetaMessageParam` has the same layout. Four tests cover the behavior that this touches.

1. **Compare serialized messages.** The SDK emits the same JSON as v1, apart from the order of keys in a beta system message. If a snapshot test compares raw strings, switch it to comparing parsed JSON for those messages.

2. **Keep the constructor tests.** `NewUserMessage`, `NewAssistantMessage`, `NewBetaUserMessage` and the `ToParam` methods of `Message` and `BetaMessage` work as they did, so code built on them needs no edits.

3. **Rewrite role assertions, and include an empty message.** `MessageParamRole`, `BetaMessageParamRole` and their constants were removed. Assert on the populated field, or call `GetRole()`, which returns a pointer to the role `string`. With no field set it returns `nil`, so check before dereferencing:

   ```go
   if message.OfUser != nil {
   	blocks = message.OfUser.Content
   }

   if role := message.GetRole(); role != nil && *role == "assistant" {
   	assistantTurns++
   }
   ```

4. **Feed `mcp.ToMessage` an unexpected role.** Under v1 the function placed any role into the resulting message. Under v2 only `user` and `assistant` are converted, and every other role returns an `*mcp.UnsupportedValueError`. The test should confirm that the service handles this error.